`/claude-api managed-agents-onboard`, typed into Claude Code, delegates the job of setting up an agent for Claude Managed Agents (beta), Anthropic's feature for autonomous agents.

```text
/claude-api managed-agents-onboard
```

The manual path has four stages in order. You create an agent, then set up an environment that configures where sessions run, then start a session, and finally stream the agent's responses.